After Claude Fable 5.2's safety classifiers decline a request, an application can send it to a different model. A developer can code that retry by hand, use the SDK middleware, or let the platform handle it. The last option is called server-side fallback, a beta feature offered on two platforms: the Claude API and Claude Models on Google Cloud (Anthropic managed).